A window-polling request to the Activity Feed of Anthropic's Compliance API is a GET with two headers and URL-encoded query parameters. This cURL call fetches one hour of activity:

```bash
curl --fail-with-body -sS -G \
  "https://api.anthropic.com/v1/compliance/activities" \
  -H "x-api-key: $ANTHROPIC_COMPLIANCE_ACCESS_KEY" \
  -H "anthropic-version: 2026-10-21" \
  --data-urlencode "created_at.gte=2026-04-20T07:00:00Z" \
  --data-urlencode "created_at.lt=2026-04-20T08:00:00Z" \
  --data-urlencode "limit=5000"
```

Keep `created_at.lt` at least 1 minute in the past, which makes every activity in the window already queryable. Security posture activities can take longer than that to become queryable.